A consultancy sells a competitor news monitor to three clients. The first uses the Claude API, the second Claude Platform on AWS, and the third Claude Models on Google Cloud (Anthropic managed). Before quoting, the lead engineer checks whether live lookups will need a separate third-party service for any of them.

They will not. Claude's web search tool, which gives Claude real-time web content, is available on all three platforms. On each one it works with all models, in the Messages API and in Managed Agents alike.

The setup depends on the API chosen. A Messages API request adds a `web_search` tool to `tools`, while Managed Agents has web search on by default once the agent toolset is added.

The Google Cloud label deserves care: the Google managed offering is a separate case, limited to the basic `web_search_20250305` tool in the Messages API.